A wealth adviser has a sit-down with a long-standing client on Thursday, and the figures she needs are spread across several accounts. She wants one short brief that she can carry into the room.

The `client-review` skill is written for this job. It belongs to the `meeting-prep-agent` plugin in Anthropic's `anthropics/financial-services` GitHub repository, at `plugins/agent-plugins/meeting-prep-agent/skills/client-review/SKILL.md`. The file gives Claude instructions for preparing client review meetings by pulling account data together into a concise, meeting-ready format. The preparation covers four things: a portfolio performance summary, an allocation analysis, talking points and action items.

What she receives is a draft. The repository's README says that its agents produce work for review by a qualified professional and that every output is staged for human sign-off, so she checks the brief before using it.